**`SubagentStop` hooks and structured output**

`SubagentStop` hooks in Claude Code were given two abilities in version 2.1.353: blocking structured output and reading it in `last_assistant_message`. Claude Code 2.1.354 reverted that change, so these hooks lost both abilities in that release. The Claude Code changelog names the replacement, which is a `PreToolUse` hook on `StructuredOutput`.